A production planner whose company runs on Infor software wants two things from Claude: to check stock levels, and to update records without leaving the conversation. These needs are met by two different plugins. Claude for Manufacturing, from Anthropic, includes an Infor connector that lets teams look up records. Buyers and planners can use it to check purchase orders and stock before they act, because Claude looks them up in Infor. Making changes in Infor from Claude is done with Infor's own plugin, which is separate. Anthropic's announcement of November 12, 2026 said that Infor, a maker of core software for manufacturers, was also releasing that plugin. The planner's stock checks therefore go through the connector in Claude for Manufacturing, and the updates go through Infor's plugin.